**An append-only harness under preserved thinking**

An append-only harness is a Claude API client that adds new content to the end of a conversation and alters nothing it has already sent, whether directly or as a side effect. Teams often adopt this design for prompt caching. It also satisfies preserved thinking, the check on models such as Claude Mythos 5.2 and Claude Haiku 5.5 that keeps a replayed `thinking` block valid only while the conversation before it is unchanged. The two disciplines are very nearly identical, so a harness already built this way for caching bears no additional cost.